**`max_items` on `anthropic_beta_tunnels`**

`max_items` is an optional Number argument of `anthropic_beta_tunnels`, the data source that lists tunnels in the Anthropic Terraform provider, which is in public beta. It sets the maximum number of items to fetch. Two cases remove the limit: if the argument is unset, or if it is 0, all items are fetched. A value of 0 therefore does not ask for an empty list.

```hcl
data "anthropic_beta_tunnels" "limited" {
  max_items = 5
}
```